An engineer at a hotel chain is drawing up a setup checklist. Claude will reach the chain's internal room-inventory server in two ways: from an agent built in the Claude Console, and from direct calls in a booking backend. She is unsure which line of the checklist the opt-in header belongs on.

Both paths use MCP tunnels on Claude Platform, a research preview that connects a workspace to private Model Context Protocol (MCP) servers. The required beta headers for the feature are `mcp-client-2026-11-21`, `mcp-client-2026-09-15` or `mcp-client-2025-11-20`, and they are listed for the Messages API only. Claude Managed Agents supports tunnels too, but it is not named alongside those headers.

The header therefore goes on the backend line, as the `anthropic-beta` value on Messages API requests. On the Console line, she selects the tunnel under **MCP servers** and fills in **Subdomain** and **Path**.